# How to move into and out of `acceptEdits` and plan mode in the Claude Code CLI

Claude Code's permission modes control what Claude does without asking. Two of them are covered here: `acceptEdits`, where Claude creates and edits files in your working directory on your computer without prompting, and plan mode, where Claude proposes changes before it starts the work.

**Turn on `acceptEdits`.** From Manual mode (config value `default`), one press of `Shift+Tab` gets you there. To begin a session in it, launch with the flag:

```bash
claude --permission-mode acceptEdits
```

Confirm the switch by looking for `⏵⏵ accept edits on` in the status bar.

**Turn on plan mode.** Pass the flag at launch:

```bash
claude --permission-mode plan
```

In a running session you can also press `Shift+Tab`, or put `/plan` in front of a single prompt. Those two routes apply unless `/plan` opens a sidebar in your session. The sidebar can appear in Claude Code v2.1.346 or later, and only when the session starts in fullscreen mode in a terminal at least 110 columns wide. In such a session, running `/plan` leaves you in your current permission mode, so use the launch flag when you want plan mode.

**Leave plan mode.** Look at the screen before pressing anything:

1. If no approval prompt is open, press `Shift+Tab`.
2. If Claude is showing the plan approval prompt, press `Esc` first. Pressing `Shift+Tab` at that prompt approves the plan, and approving a plan lets Claude start editing.